**Pre-send checklist: the follow-up request after a mixed Claude tool response**

Use this list when a Claude Messages API response has `stop_reason: "tool_use"` and contains both a client tool call, which your code runs, and a server tool call that the API has not run yet. A request that enables Resumable Messages (beta) follows that feature's procedure instead. The quoted errors are 400 `invalid_request_error` messages for web search, and other server tools put their own names in them.

- **History.** The earlier messages are all present, and the response's `content` follows them, unedited, as an `assistant` message.
- **Result count.** Each client `tool_use` block has one `tool_result` block, and the waiting server call has none. A missing result fails with `` `tool_use` ids were found without `tool_result` blocks immediately after ``.
- **Nothing in front.** Text or other content ahead of the results produces that same message.
- **Nothing behind.** Content after the results fails with ``was found without a corresponding `web_search_tool_result` block``. Under programmatic tool calling, where code in the `code_execution` tool makes the call, the message is `only tool_result blocks are allowed`.
- **Tools.** The `tools` array matches the previous request. Dropping the waiting tool fails with ``but no `web_search` tool was provided``.
- **Container.** If the response included a `container`, its ID goes back in this request.
- **MCP servers.** If the waiting block has the type `mcp_tool_use`, the request repeats the earlier `mcp_servers`.

A user message that passes the result checks looks like this:

```json
{
  "role": "user",
  "content": [
    {
      "type": "tool_result",
      "tool_use_id": "toolu_01PjgRJLbXrXEMZwDNYLnBqk",
      "content": "Linux demo-host 6.8.0-52-generic x86_64 GNU/Linux"
    }
  ]
}
```